A supplier's work has caused a problem on a bracket, and the operations director wants fresh quotes. He is undecided about whether the shop that caused the trouble should get another chance to bid, and he doesn't want software settling it quietly by leaving the name off.

The `supplier-quote-request` skill in the Claude for Manufacturing plugin includes the incumbent on its step 8 candidate list for comparison. The incumbent is normally the supplier on the current purchase orders. When the sourcing event was triggered by a supplier-caused flag, the implicated supplier is the incumbent.

Whether to invite that supplier back is the buyer's call. The candidate list says so explicitly rather than deciding either way, which fits the rule that in this skill the buyer makes every decision. The director and his buyer see the name and choose.